**Which plugin-name problems in marketplace.json are Errors and which are just Warnings? I assumed anything Anthropic-sounding was an Error.**

That assumption is only partly right, because Claude Code's `claude plugin validate` has two separate messages. `Plugin name "x" is reserved: it passes as one of Anthropic's own` is an Error. `Plugin name "x" reads as one of Anthropic's own` is only a Warning.

Two common mistakes in an entry's `name` are also Errors. A space triggers `Plugin name cannot contain spaces. Use kebab-case (e.g., "my-plugin")`, so write `code-formatter` rather than `code formatter`. Two entries in `plugins` with the same name trigger `Duplicate plugin name "x" found in marketplace`, which you resolve by renaming or removing one of them.